**Decision guide: which form of `agent` to pass when creating a Managed Agents session**

Every Claude Managed Agents session starts from an agent that already exists. The agent is the reusable, versioned object made with `client.beta.agents.create()` in the TypeScript SDK, and `client.beta.sessions.create()` refers to it by ID. The `agent` parameter is one of the two required fields on session creation, alongside `environment_id`, and it comes in three forms.

| You want | Pass |
|---|---|
| Whatever version of the agent is newest | a string, such as `"agent_abc123"` |
| One exact version | `{type: "agent", id, version}` |
| The agent with changes for a single session | `{type: "agent_with_overrides", id, version?, ...}` |

**Choose the string** when new sessions should pick up the latest version of the agent. It is the shortest form.

**Choose the pinned object** when the session must run a version that you name, even if a later one exists:

```ts
const session = await client.beta.sessions.create({
  agent: { type: "agent", id: agent.id, version: agent.version },
  environment_id: environmentId,
});
```

**Choose overrides** when one run needs something different from the stored configuration. Five fields can be overridden: `model`, `system`, `tools`, `mcp_servers` and `skills`. The change applies to that session alone. In this form `version` may be supplied or left out.

None of the three forms removes the need to create the agent first, since even the override object carries the `id` of an existing agent. Everything else on the request, including `title`, `resources`, `initial_events`, `vault_ids`, `budget`, `async_tools` and `metadata`, is optional whichever form you choose.